**Verifying Zoom webhook signatures needs the raw body**

A Zoom webhook signature check, as written in the Zoom plugin's distributed meeting fallback reference, hashes a message built from the timestamp and the raw request body, so an Express server has to keep that body as it arrived:

```ts
const msg = `v0:${ts}:${rawBody}`;
```

To make the text available, the reference, part of `partner-built/zoom-plugin` in `anthropics/knowledge-work-plugins`, saves it to `req.rawBody` through the `verify` option of the JSON middleware:

```ts
app.use(express.json({
  verify: (req: any, _res, buf) => {
    req.rawBody = buf.toString('utf8');
  },
}));
```